Every Claude Code artifact is private to its author by default. An artifact is a live, interactive web page that Claude Code builds from the full context of a session, and Anthropic describes it as shareable, but private is the state in which each one begins. Anthropic stated this default when it announced the feature in beta for Team and Enterprise organizations on June 18, 2026.